**Is tool approval in Claude Managed Agents one global mode, like `permissionMode` in my TypeScript Agent SDK app?**

No, it's set tool by tool. Claude Managed Agents (beta) replaces the Claude Agent SDK's `permission_mode` and `can_use_tool` (TypeScript: `permissionMode`, `canUseTool`) with a per-tool `permission_policy`. Java and PHP spell it `permissionPolicy`, and C# and Go spell it `PermissionPolicy`. It takes one of three values: `always_allow`, `always_ask`, or `auto`. When a call pauses for your approval, your client responds by sending a `user.tool_confirmation` event. To review every call to a built-in tool, choose `always_ask`. With `auto`, the server evaluates each call, and one that it judges safe runs without reaching your client.